**I heard Claude Code can show a busy indicator on the terminal tab. I assumed every terminal gets that, but I never see it. What's going on?**

Only some terminals get it. Claude Code reports its in-progress state in ConEmu, Ghostty 1.2.0 or later, and iTerm2 3.6.6 or later, and in no others. In those terminals the indicator appears on the tab or in the taskbar, letting you tell from a different tab or window that the session is still working.

The Boolean `terminalProgressBarEnabled` governs the feature and defaults to `true`; in `/config` it is labeled **Terminal progress bar**. If your terminal is supported, check that nothing has turned it off, because this entry in any settings file stops the reporting:

```json
{
  "terminalProgressBarEnabled": false
}
```